**Q: Our identity provider only sends back an id_token on refresh if the request asks for `openid` again. Can the Claude apps gateway cope with that?**

Yes. Claude Code 2.1.260 (September 3, 2026) added `oidc.scope_on_refresh` to the Claude apps gateway for this situation: identity providers (IdPs) that return an id_token on refresh only when they are asked for `openid` again. If that describes your IdP, `oidc.scope_on_refresh` is the gateway option to look at.

The same release improved the gateway's refresh-failure log so that it names the step that failed. If refreshes are failing, that log entry helps you see where the process stopped before you change any configuration.